**Q: I have several social accounts in my Typefully workspace. Am I right that I only connect to Claude once, rather than account by account?**

That's right, going by the Typefully listing on Claude's marketplace. Its wording is: "Connect once and Claude can manage every social media account in your Typefully workspace." A single connection therefore covers all the accounts held in that workspace. Typefully is a social media scheduler for X (Twitter), LinkedIn, Substack, Threads, Bluesky, and Mastodon. If your workspace contained an X account, a LinkedIn account, and a Bluesky account, for example, the one connection would let Claude manage all three.